`kubectl create secret generic` loads your new certificate authority (CA) into each cluster when you replace a self-supplied CA on a Helm-installed Claude Enterprise MCP tunnel. Run it where the new files are, with a new Secret name:

```bash
kubectl -n mcp-tunnel create secret generic <new-name> \
  --from-file=ca.crt --from-file=ca.key
```

Record the old name from `certificates.caSecret`, set that value to the new name, and upgrade at your recorded chart version and digest:

```bash
helm upgrade mcp-tunnel \
  oci://us-docker.pkg.dev/anthropic-public-registry/charts/tunnel:<chart-version>@<chart-digest> \
  -n mcp-tunnel \
  -f values.yaml \
  --set setup.force=true
```

The new certificate is then in service, which `helm rollback` doesn't undo. Adjust `mcp-tunnel` if your install has another name.